**A blank screen while tools keep running**

An agent debugging a project may read file after file and show nothing, so the person watching has no idea what is happening. Anthropic's documented remedy keeps a tally of tool-calling steps that produced no visible output and asks Claude for an update only after several of them. That timing delivers the request just when the wait calls for it. The request itself is a turn-scoped system message, meaning a `system` entry in `messages` with `"clear_at": "next_user_message"` that applies until the next user message. This beta Claude API approach is known as reminding a quiet agent to send progress updates.